**Pre-release checklist: a long-running Go agent on Claude Sonnet 5.6**

This list suits an agent built with the Go SDK's tool runner that combines the memory tool with context editing. Context editing is in beta (header `context-management-2025-06-27`), and its `clear_tool_uses_20250919` strategy removes old tool results as the prompt grows. The memory tool lets Claude save notes to files.

- [ ] **Run a session long enough to trigger clearing.** The memory tool tells Claude to save its progress as it works. The API can also warn Claude to save important information as the clearing threshold nears, but it sends no such warning on Claude Sonnet 5.6 or Claude Opus 5.6. Only a test shows whether the notes get written in time.
- [ ] **Check Claude's work after results are cleared.** Look for steps where it needed a detail from an earlier tool result and no longer had it.
- [ ] **Protect the tools behind those losses.** List each one in the `exclude_tools` option, which Go and C# spell `ExcludeTools` and which Java and PHP spell `excludeTools`.
- [ ] **Count the cost of every exclusion.** An excluded tool's results are never cleared, so they keep consuming context for the rest of the conversation.
- [ ] **Confirm that nothing relies on `compaction_control`.** That parameter enables client-side compaction, where the SDK swaps the history for a summary. The Go SDK has a tool runner but doesn't support it, and neither do the C#, Java or PHP SDKs.
- [ ] **If summaries are wanted, request them from the server.** Server-side compaction at a token threshold works with all four of those tool runners through the `compact_20260112` edit in the request's `context_management` parameter.